The Claude Team plan, which Anthropic announced on May 1, 2024, was priced at $30 per user per month. It required a minimum of 5 seats. The plan gave teams a workspace with more usage per member than the Claude Pro plan, plus administrative tools for managing users and billing. Both the $30 rate and the five-seat minimum are the terms Anthropic stated at that launch.